A manager at a tabletop-game publisher asks for the names of the playtest-summary sessions that last night's review missed. The developer has clicked all over the console and found only a number.

No list exists there. The risk detection page of a self-hosted Managed Agents console reports unreviewed sessions as a count, in the form **Last checked 6 of 9 sessions**. The server log is where the sessions are named. Search it for these four strings:

- `call failed`
- `no usable reply`
- `session not reviewed`
- `session left out`

On Docker Compose, `docker compose logs migrate cma-server` prints the log. On Kubernetes, use `kubectl -n cma-server logs -l anthropic.com/role=server --tail=-1 --prefix`. The matching lines give the manager the session names, and the search should happen before the server is restarted.